Priya maintains an internal tooling repository and enjoys how Claude Code reads files, runs commands and works through a problem step by step. She now wants that behavior inside her team's automation, and she had started writing her own loop that calls a model and executes tools.

She can drop that loop and use the Agent SDK, which gives her the same tools, agent loop and context management that power Claude Code. It comes in two forms. For shell scripts and CI/CD pipelines, the CLI form is `claude -p`, which runs Claude Code non-interactively with a prompt. For full programmatic control, there are Python and TypeScript packages, which offer structured outputs, tool approval callbacks and native message objects.

Priya uses `claude -p` for her pipeline steps and picks the Python package for a service that must approve each tool call in code.